**Q: Snowflake in the Claude marketplace: which tools?**

Two are named. Under its "Tools" heading, the Snowflake listing in the Claude marketplace on claude.com shows Cortex Agents first and Cortex Search second. The listing is for the Snowflake MCP server, which retrieves structured and unstructured data from a user's Snowflake account. Of the pair, Cortex Agents also comes up in the listing's description, which says that the server supports it. Cortex Search appears only in the tool list.